Owen, a backend developer at a ticketing startup, assumed that minor chores in Claude Code, like naming a session, would be handled by Haiku. His team's Amazon Bedrock usage showed Sonnet requests instead, and nobody had asked for Sonnet.

These chores are background tasks, with session title generation as one example. Claude Code sends them to its small/fast model, which is normally a Haiku-class model. The Amazon Bedrock Invoke API is an exception: there Claude Code uses the default Sonnet model for background tasks, since Haiku may not be enabled in every account or region. That explains what Owen saw.

A session that uses only Mantle follows another rule, and its background tasks run on the primary model. If Owen wants Haiku to carry them, he sets `ANTHROPIC_DEFAULT_HAIKU_MODEL` to a model ID available in his account.